**How can I tell when a queued job in my Claude self-hosted environment got handed to a sandbox?**

Read `acknowledged_at` on the work item. In the Claude API (beta), a work item is a unit of work in a self-hosted environment, represented by a `BetaSelfHostedWork` object. Its `acknowledged_at` field is an RFC 3339 timestamp for when the item was acknowledged and assigned to a self-hosted sandbox. The type is string or null, so code that reads it should handle null. Don't confuse it with two neighboring fields: `created_at` records when the work was created, and `started_at` records when execution started.